Cryptic crossword clues take some working out, so the author of a clue-writing tool let Claude Haiku 4.5 reason first, using `"thinking": {"type": "enabled", "budget_tokens": 8000}`. Moving to Claude Haiku 5.5, he wants one full request body to copy.

The replacement in the Messages API is adaptive thinking. A fixed thinking budget returns a 400 error on Claude Haiku 5.5, so the `thinking` value changes, and `output_config.effort` now sets how much the model thinks:

```json
{
  "model": "claude-haiku-5-5",
  "max_tokens": 16000,
  "thinking": { "type": "adaptive" },
  "output_config": { "effort": "medium" },
  "messages": [
    { "role": "user", "content": "Write a cryptic clue for LANTERN." }
  ]
}
```

Compared with his old request, three things differ: the model ID, the `thinking` object (which no longer carries `budget_tokens`), and the added `output_config`. The `max_tokens` and `messages` fields keep the same shape.